**`success`, `status_code`, `error`, and `error_class`**

`success` on Claude Code's `claude_code.llm_request` span (beta tracing) is `true` or `false`. When the request failed, the span adds further detail. `status_code` holds the HTTP status code and `error` holds the error message. `error_class` holds a short token for the class of error, such as `api_timeout` or `server_overload`, and requires Claude Code v2.1.268 or later.